**Repeating `POST /v1/organizations/plugins/{plugin_id}` on every run**

`POST /v1/organizations/plugins/{plugin_id}` has an effect even when it names the version members already have. In the Claude Enterprise Plugins API, each successful request sets the plugin's pin (its chosen version) through the API again and cancels any wait, meaning a stored version held for its content scan. This matters because no field reveals whether the pin was last set through the API or in claude.ai. A pipeline that should determine what is served therefore sends the request on every run.